**Worked example: tracing a decision through Outlook email with Claude**

Priya has connected her Outlook mailbox through Claude's Microsoft 365 connector and wants to know how her team picked a vendor.

**First attempt.** She types, "What happened with the vendor, the budget, and everything around it?" The results are partly irrelevant. When connector searches come back incomplete or off target, the remedies are to be specific, to give locations such as site names, date ranges, or document types, to use exact phrases, to split a complex question into simpler ones, and to check the spelling of names, projects, and technical terms.

**Second attempt.** Priya splits her question in two:

- "Find emails from the last week about the Q4 budget."
- "Summarize the email thread about the vendor selection process."

For the second prompt, Claude reads the long thread and gives her a summary with its key points and decisions.

**A gap appears.** Priya remembers an early proposal that isn't in the results, and she knows it was archived. Which archive holds it decides the outcome. Claude can search every folder in the primary Outlook mailbox, and that includes its Archive folder. Claude doesn't search the separate Online Archive mailbox, also called the In-Place Archive, so messages that a retention policy has moved there won't appear.

**Resolution.** In Outlook she finds the proposal in the Online Archive. She has two ways to work with it: move the message back into a folder in her primary mailbox, or open it in Outlook and paste the content into the chat. She pastes it and asks Claude to compare it with the thread summary.